A demand generation marketer asks Claude how strongly an account is scoring and what automated research has already concluded about it. She half expects a one-word rating.

Under the account-research skill in the Common Room plugin, she gets a number instead. The Organization property `leadScores` returns this shape for each configured score:

```
{scoreId, score, percentile}
```

The skill tells Claude to report the raw score or percentile and never a label.

The research half of her question comes from a second Organization property, `researchResults`, which holds RoomieAI research answers. Each answer carries its `promptName`, and the field `isPrimaryPrompt` marks which one is the primary account summary. Both properties are requested through commonroom_list_objects when a question needs them.